A device administrator at a university lab manages a mix of Macs and Windows PCs that already receive a centrally pushed policy for Claude Code. Researchers sign in to Claude Desktop with a Claude account, and he has been asked to roll out the rules for connecting to remote machines. He isn't sure where they belong.

Three keys are involved: `sshConfigs` (saved SSH connections), `sshHostAllowlist` (approved hosts) and `disableDesktopLocalSessions` (turns off local sessions). They go in Claude Code's managed settings on each user's computer. When a computer has Claude Code's mobile device management (MDM) policy, he should use that policy:

- On macOS, it is the `com.anthropic.claudecode` managed preferences domain.
- On Windows, it is the `HKLM\SOFTWARE\Policies\ClaudeCode` registry key.

Only a computer with no MDM policy for Claude Code should get the keys through the managed settings file.